At 32000 Hz, 20 ms of audio is 640 samples, and that is the chunk size used for a virtual microphone in the Zoom plugin's Windows Video SDK example.

```cpp
const int SAMPLES_PER_CHUNK = 640;
const int BYTES_PER_CHUNK = SAMPLES_PER_CHUNK * sizeof(short);
```

Each chunk of 16-bit samples goes out through `m_sender->send(buffer, BYTES_PER_CHUNK, SAMPLE_RATE)`. The returned `ZoomVideoSDKErrors` value is compared with `ZoomVideoSDKErrors_Success`, and failures are written to the console. Sending continues as long as the sending flag stays set and the sender pointer remains valid. All of this happens in `VirtualMic::SendLoop()`.